# Calling Managed Agents over raw HTTP

Claude Managed Agents can be driven entirely with cURL or any other HTTP client, which suits work done without an SDK. The feature is in beta, so every request names the beta in a header alongside the API version and the key. A Bash array keeps the four headers in one place:

```bash
export ANTHROPIC_API_KEY="your-api-key"

HEADERS=(
  -H "Content-Type: application/json"
  -H "x-api-key: $ANTHROPIC_API_KEY"
  -H "anthropic-version: 2026-10-21"
  -H "anthropic-beta: managed-agents-2026-04-01"
)
```

Three resources are involved in starting work: an environment, an agent and a session. The environment comes from `POST /v1/environments`, whose body holds a `name` and a `config`:

```bash
curl -X POST https://api.anthropic.com/v1/environments \
  "${HEADERS[@]}" \
  -d '{
    "name": "my-dev-env",
    "config": {
      "type": "cloud",
      "networking": { "type": "limited", "allow_package_managers": true, "allow_mcp_servers": true }
    }
  }'
```

The agent is the resource that carries the configuration of the model. Under `managed-agents-2026-04-01`, `POST /v1/agents` takes `model`, `system` and `tools` at the top level of its JSON body.

A session refers to an agent through its `agent` field and to an environment through `environment_id`. Order matters for the agent: it has to exist before a session can point at it. The call to `POST /v1/agents` therefore always comes first, and `POST /v1/sessions` follows, using the agent ID that the first call returned.